Lyft's customer support hit what Anthropic's case study calls a critical inflection point in 2023. Contacts to support were at an all-time high, customer expectations were rising, and the support experience was not keeping pace. Riders and drivers waited 30 to 40 minutes to connect with an agent. Once they did get through, the agent was in some instances handling three or four customers at the same time.